**Briefing: Zoom Phone scenarios for administrators and operations teams**

*Subject.* The partner-built Zoom plugin in Anthropic's knowledge-work-plugins GitHub repository helps Claude plan, build and debug Zoom integrations. The last three scenarios in its Zoom Phone skill, numbered 6 through 8, concern data migration, routing configuration and handoff to another Zoom product.

*Scenario 6, call history modernization.* This applies to an integration that depends on legacy call log fields. The target of the migration is call history/call element IDs. The scenario attaches one requirement, which is that old records stay backward compatible as the integration moves to the newer identifiers.

*Scenario 7, call handling admin automation.* Here the tool is the set of Zoom Phone call handling APIs, and the goal is standardized routing. Three routing cases are covered: business, closed and holiday. The objects being configured are users, auto receptionists and call queues, so an organization that wants all of its call queues to treat holidays the same way falls under this scenario.

*Scenario 8, the blended Phone + Contact Center journey.* This pattern takes interactions that begin on Zoom Phone and routes them into Zoom Contact Center workflows, either for follow-up or for escalation. It does so using shared CRM context, meaning information from the customer relationship management system that is available to both sides of the handoff.

*How they differ.* Scenario 6 changes how an integration identifies call records, scenario 7 changes how calls are routed within Zoom Phone, and scenario 8 carries an interaction from Zoom Phone into Contact Center.